The grant-rfp-writer skill in Anthropic's Small Business plugin tells Claude to begin a proposal draft by pulling the closest past submission and adapting it. Its drafting reference says this is how experienced bidders hit volume, and that reused language has usually already survived an evaluation. A warning comes with the advice: "Adapt, do not paste." Copied text fails reliably in three ways. The wrong agency name survives, an outdated number survives, or the text answers a different requirement from the one now asked. Every reused paragraph is therefore read against the current requirement.